A policy meant to cover the Files API and nothing else on Claude Platform on AWS should enumerate its IAM actions:

```text
CreateFile
GetFile
ListFiles
DeleteFile
```

A shortcut based on the name ending goes wrong twice. `ListFiles` finishes with "files", so it drops out. Four user profile actions (`CreateUserProfile`, `GetUserProfile`, `UpdateUserProfile`, `DeleteUserProfile`) come in, since "Profile" finishes with "file" and action matching is case-insensitive. Both problems arise, in allows and denies alike, with the wildcard `aws-external-anthropic:*File`.